**Open: a Publishing value in Claude organizations**

**Open** is the value of the **Publishing** setting that lets members of a Claude Team or Enterprise organization publish plugins without review. One condition still applies. Where the organization scans what members publish, the plugin goes live after the security scan passes. The **Publishing** setting is under **Policy** in **Organization settings**, and its other values are **Requires review** and **Off**.